Forty dashboards cover a streaming company's services, and the platform engineer's first draft wires all of them to Claude at once, including a number that swings wildly from day to day.

Claude Academy's AI-native SDLC playbook begins its monitoring loop much smaller. In the first step, the service owner or platform engineer picks one metric with a stable rolling baseline. The playbook's examples are CI test failure rate, post-deploy 5xx rate and PR cycle time. The baseline matters because the detection script takes the metric's normal level as the mean of the last 30 days of hourly readings and draws control bands, ranges measured in standard deviations, around it. The script invokes Claude when a band is breached. This engineer could choose CI test failure rate, which the playbook's example config declares like this:

```yaml
metric: ci_test_failure_rate
baseline: rolling_30d
```